**Do the account managers need Git logins?**

An engineer at an advertising agency, Tunde, keeps the agency's Claude plugins in a private repository. Forty account managers should be able to use them, and most have never touched Git. He has started a spreadsheet of accounts to create and repository invitations to send.

He can delete it. With organization plugin sync on claude.ai, members need no access to the marketplace repository, which is the repository that lists and holds the organization's plugins, and their own Git credentials play no part. Sync reads the repository's default branch through the organization's connection on claude.ai, using the GitHub or GitLab connection that matches where the repository is hosted.

Tunde's remaining jobs are to give that organization-level connection access to the repository and to keep the plugins on the default branch. The account managers find them under **Customize > Plugins**.